A podcaster's technical producer built a Windows studio app whose large tile should follow whoever is talking, but he only made the tile visible and it isn't tracking anyone. According to the Custom UI example for the Zoom Meeting SDK in the Zoom plugin (anthropics/knowledge-work-plugins), an active speaker element needs `Start()`. Calling `Show()` alone is not enough, since `Start()` is what begins active speaker tracking. The active element is a video element of type `VideoRenderElement_ACTIVE`, created in the video container and cast to `IActiveVideoRenderElement`:

```cpp
IVideoRenderElement* pElement = nullptr;
err = pVideoContainer->CreateVideoElement(&pElement, VideoRenderElement_ACTIVE);

IActiveVideoRenderElement* pActive = dynamic_cast<IActiveVideoRenderElement*>(pElement);
RECT activeRect = { 0, 0, windowWidth, (int)(windowHeight * 0.7) };
pActive->SetPos(activeRect);
pActive->Show();
pActive->Start();  // Begin auto-tracking active speaker
```